Before moving timeline entries into a brief or statement of facts, counsel needs a quick way to see which ones to check. Provenance tags, the inline labels showing where an entry came from, are described as the fastest such signal, and for that reason Claude is told never to strip or collapse them. Entries whose tag includes `verify`, such as `[model knowledge — verify]`, are said to carry higher fabrication risk than those drawn from documents, so they should be checked first. Both points are stated in the `/chronology` skill of Anthropic's litigation-legal plugin (anthropics/claude-for-legal).